**Which part of the Claude for Work webinar answers your question?**

Anthropic's on-demand webinar "Claude for Work: Unlocking the power of Claude with research and the Google Workspace integration" covers several topics. This guide matches common questions to the part of the session that addresses each one.

**If you want to know how Research works,** the session explains how Claude uses it. Research is the Claude capability that carries out multiple searches, covering both the internal data a user has connected and the web.

**If you want to know the thinking behind the features,** listen to Scott White. He is Head of Product, Enterprise at Anthropic, and he presents the vision for Research and the Google Workspace integration.

**If you want to see the features in use,** watch the live demonstrations given by Anthropic's Applied AI team, which come after White's portion. They show Claude analyzing calendar events, emails and documents alongside searches of the web.

**If you are weighing Anthropic's headline claim,** note whose claim it is. Anthropic's webinar page says the session shows Claude changing from a helpful assistant into a powerful collaborator that delivers insights in minutes.

**If you are an administrator,** the webinar has material for your role. It provides implementation guidance for administrators who are enabling Research and the Google Workspace integration across their organization.